**Good scores that still fail the command**

A Claude Code plugin suite can produce results that look fine and still end with exit code 1, which matters to teams that gate CI on `claude plugin eval`. One reason is the default bar: unless told otherwise, the command requires 1.0 from every case, and a single case short of perfect fails it. If the score you require is lower than that, say so on the command line. The option that sets the bar is `--threshold`.